# Worked example: moving a class schedule MCP server into the Claude app

A school has an MCP server, built with the MCP Python SDK, that lets Claude look up class schedules. During testing, Claude Code reached it at `http://localhost:8000/mcp`. The school now wants it at the hostname `classes.example.com`, with the same path.

**Code.** Sign-in comes first, unless all the tools are safe for anyone to use. The developer then lets the server accept network requests by setting `host` and naming the public hostname in `allowed_hosts`:

```python
from mcp.server.transport_security import TransportSecuritySettings

security = TransportSecuritySettings(
    allowed_hosts=["classes.example.com", "classes.example.com:*"],
)

if __name__ == "__main__":
    mcp.run(
        transport="streamable-http",
        host="0.0.0.0",
        transport_security=security,
    )
```

**Deployment.** The code goes to a hosting service that handles HTTPS. That service forwards each request to the server's port, so the developer enters 8000, the SDK's default, in the service's settings.

**URL.** Three parts of the test address change and one stays. The scheme becomes `https`, because the Claude app needs a public HTTPS URL. The hostname replaces localhost, which the app can't reach from Anthropic's cloud. The port number disappears, since the Claude app connects only on the standard HTTPS port. The `/mcp` path remains. The result is `https://classes.example.com/mcp`.

**Adding it to Claude.** An MCP server added by URL is called a custom connector in the Claude app. To create one, open the Plugins page, select Add, choose Add custom connector, and enter the URL. If the school is on a Team or Enterprise plan, an Owner of the organization enters it in the organization settings under Connectors instead. Each person then connects once from their own list of connectors and signs in.